**Event model of the Android bridge in Zoom's React Native Meeting SDK wrapper**

The Android bridge of Zoom's React Native Meeting SDK wrapper includes emitter plumbing, meaning code for emitting events, but its set of supported events is empty. This observation comes from the troubleshooting notes of the partner-built Zoom plugin for Claude, in the anthropics/knowledge-work-plugins repository. The notes warn developers not to assume parity with native event coverage unless they add a custom extension.